**Limits on actions in the PointOne connector**

PointOne's connector for Claude operates under four kinds of constraint. All actions taken through it remain subject to the user's permissions, firm settings, ownership restrictions, and ethical walls. The rule covers everything the connector offers, from finding clients and matters to updating time entries, submitting eligible entries for billing, and requesting firm-wide summaries. PointOne itself is an AI-powered timekeeping and billing-compliance platform for law firms.